Sales of garden gloves are slow at Oyelaran's nursery, and he has boxes of them in the back. A friend suggests that the post should hint they are about to run out, to hurry people along.

The social-content-engine skill in Anthropic's small-business plugin has a rule for this kind of wording. Claude is told never to write "limited stock" or "almost gone" unless the inventory number supports it. For a connected Shopify store, that number is in the field `variants[].inventory_quantity`, which Claude reads along with the rest of the product and variant data. With plenty of gloves on record, neither phrase goes into Oyelaran's caption. The rule is one of the skill's price and claim rules, alongside stating only prices that the connector returned and making a "was X, now Y" claim only when Shopify's data backs it.